**I want one search box that suggests both airports and cities as the user types. Which part of Amadeus Travel Builder fits, and how are the matches ordered?**

Use `airport-city-search`. This component of the Amadeus Travel Builder plugin for Claude is for writing application code for a unified airport and city typeahead, meaning a single field that offers suggestions during typing, on the Amadeus Travel Builder APIs. According to the plugin's marketplace listing, it runs a keyword search across airports and cities together, and the keyword can be a name or an IATA code. Results are ranked by traveler traffic. The plugin also has a separate `city-search` component, but `airport-city-search` is the one described as covering airports and cities in a single typeahead.